# Treating Claude Science Output as Work to Be Verified

Claude Science is a set of tools for scientific research that can be added to Claude. With it turned on, a researcher guides an analysis while Claude cleans the data, writes and runs the code, and makes figures for a paper. Claude can also check papers and scientific databases, propose hypotheses, review the literature, and draft a manuscript.

All of this output can contain errors, because Claude can make mistakes. A result from Claude Science should therefore be checked before anyone relies on it. That applies in three settings: further research that builds on the result, publication of the result, and decisions made because of it. A table that looks finished, or a figure formatted for a journal, still needs this check.

The most direct way to begin is to question Claude itself. When a number or a figure matters, the researcher can ask Claude how it was made. A request might read, "Show me how you got the effect size in the second table," or "How was this gene expression plot produced?" Claude Science also lets the user see the code that produced a result, or download the analysis as a Jupyter notebook and explore it in their own tools.

Checking a result does not widen what the product is meant for. Claude Science is a research tool, and it is not intended for clinical or diagnostic use. The Claude Science: Life sciences plugins cover fields in biology, chemistry, and clinical research, but the same limit holds for that work.